**Sending only the new ID resets the rest**

How hard the model works, whether it runs in premium-priced fast mode, and where inference happens are all stored next to the model ID on a Claude Managed Agents (beta) agent. An update to a new model that names just the ID resets all three, because the whole value is replaced. Looking up the agent first shows the current choices, so the wanted ones can be included. They are `effort`, `speed` and `inference_geo`, inside the `model` field.